To identify which GitHub App installation was linked to or unlinked from an organization, read the `github_app_installation_linked` or `github_app_installation_unlinked` activity in the Claude Compliance API (`GET /v1/compliance/activities`). The login of the account hosting the App may be present in `github_account_login`. Whether GitHub reports that account as an "Organization" or a "User" may be present in `github_account_type`. Both of those are optional and can be null; the one identifier of the three that is required is the installation's numeric GitHub ID, `github_installation_id`.